Dmitri builds a tool that writes lighting cue sheets for community theaters. A quick model drafts the cues after a stronger one outlines the show act by act. He has limited the outline's length and is about to add a prompt rule asking the quick model to guess whether the outline stopped early.

The guess isn't needed. In the Claude API advisor tool (beta), the quick model is the executor and the stronger one is the advisor. The limit is `max_tokens` in the tool definition, which bounds the advisor's thinking plus text per call:

```json
{
  "type": "advisor_20260301",
  "name": "advisor",
  "model": "claude-opus-5-5",
  "max_tokens": 2000
}
```

When the advisor's output hits that cap, a truncation note is appended to the advice that the executor sees. Dmitri's own code can detect the same event through `stop_reason: "max_tokens"` on the `advisor_tool_result` block.